**Q: `claude plugin validate` passes on my mod, so the files must be fine, right? But Claude Code still acts as if the mod isn't there.**

A pass alone doesn't settle it. Look at the output of `claude plugin validate` again and check for a `hooks` line. If validation passes and lists no `hooks` line, then `hooks/hooks.json` has no `modules` key, or the key is misspelled.

Add the key to `hooks/hooks.json`, or correct its spelling:

```json
{
  "modules": ["./register.js"]
}
```

After the edit, run the command on the mod's directory again to see whether the `hooks` line is listed now. It works from your shell without starting a session:

```bash
claude plugin validate ./first-mod
```